# Notebooks and full apps for Claude Managed Agents: two repositories compared

Anthropic publishes example material for Claude Managed Agents, its hosted runtime for stateful, tool-using agents, in two GitHub repositories. They differ in what they contain, and their directory names differ by one character.

| | anthropics/claude-cookbooks | anthropics/claude-quickstarts |
| --- | --- | --- |
| Directory | `managed_agents` (underscore) | `managed-agents` (hyphen) |
| Contents | Notebooks | Full runnable apps |

**The cookbook side.** The notebooks run in Jupyter. The documented way in is to have `ANTHROPIC_API_KEY` set in the environment, open `data_analyst_agent.ipynb`, and execute its cells in order from first to last. The data that the notebooks consume sits in one folder, `example_data/`. The applied cookbooks draw their input CSVs and supporting assets from it, and the guided tutorials read their planted-trap fixtures from it. A directory map is provided in `example_data/OVERVIEW.md`.

**The quickstarts side.** Complete applications built on Managed Agents are found at `https://github.com/anthropics/claude-quickstarts/tree/main/managed-agents`. Among them are:

- the Slack and Linear bots
- the Sentry triage agent
- the road trip planner
- the MCP server
- the self-hosted sandbox variants, which used to live in the cookbook directory

A developer who wants to step through the Managed Agents API cell by cell starts in claude-cookbooks, and one who is looking for the Sentry triage agent or the road trip planner finds it in claude-quickstarts.